The Agent SDK has no Java version yet. On Claude Platform, Java developers work with the Java SDK, whose scope is the Claude API plus tool use with annotated classes. That second capability carries a condition: tool use through annotated Java classes is a beta feature. A plan that names "the Agent SDK for Java" therefore refers to something that is not yet available.